An integration developer at a publishing house wants editors to reach a vendor's manuscript system from Claude Desktop. The vendor gave him a client ID and two web addresses, one for signing in and one for obtaining tokens. Its identity provider publishes no discovery document.

A managed MCP server has a pair of fields for this case. With **OAuth** set to **Bring your own client** on the **Connectors** page of the Enterprise Admin Console, he enters the sign-in endpoint in **Authorization URL** and the token endpoint in **Token URL**. Both must be HTTPS endpoints, and they are always entered together as a pair.

If he can't see the two fields, something else on the entry is hiding them. **Authorization URL** and **Token URL** are hidden whenever **Tenant ID** or **Authorization server** has a value.